A moving company's quote assistant refuses to compile. Its Go developer tried to push Claude's reply straight onto the conversation slice, then started copying fields across by hand when the types didn't match.

The mismatch comes from how the Claude API's Go SDK separates incoming and outgoing data. What `client.Messages.New` returns is a `Message`, and its `Content` holds `ContentBlockUnion` items. What you send uses `Param` types: the history is a `[]anthropic.MessageParam`, and tool results are `anthropic.ContentBlockParamUnion` values. No manual copying is needed, because `resp.ToParam()` converts a `Message` to a `MessageParam` in one call.

```go
messages := []anthropic.MessageParam{
    anthropic.NewUserMessage(anthropic.NewTextBlock("How many boxes in total?")),
}
// after resp comes back:
messages = append(messages, resp.ToParam())

toolResults := []anthropic.ContentBlockParamUnion{}
```

Read from `resp.Content` when inspecting the reply, and build `Param` values when preparing the next request.